A chat that runs for many turns against the Claude API keeps growing, because the Messages API is stateless and the history normally travels with every request. When that history gets large, the server can replace older context with a summary on its own, starting at 150K input tokens unless the trigger differs from its default. This server-side summarization is called compaction, and it is currently in beta.